**Q: What does the legal-clinic reference card say Claude is and isn't for?**

The card gives one yes and two noes. Claude can help with starting points. It can't provide final work product, and it can't provide authoritative citations. This guidance appears on the one-page student reference card generated by `/ramp --card` in the legal-clinic plugin, part of Anthropic's claude-for-legal repository; `/ramp` is the skill that onboards law clinic students each semester. For a student, that means a first draft or a research roadmap is a fair thing to ask for, while the finished document and the verified citations remain the student's work, subject to the professor's review.